**I set `gain: 2` on a cue to make it louder. My mod's dark mode still applies, yet the speaker button vanished. Why?**

`gain` runs from 0 to 1, and an out-of-range value in `sound` makes the whole `$.theme.set` call fail. If your Claude Code mod handles the failure like this, the theme reloads without sound, so the Claude Desktop app's Code tab shows no speaker button:

```javascript
const look = { overrideColorScheme: 'dark' }

try {
  await $.theme.set({ ...look, sound })
} catch (error) {
  $.ui.log(error.message)
  await $.theme.set(look)
}
```

The logged message appears in the transcript and names the field to fix:

```text
sound.cues.done.layers[0].gain is a number, 0 to 1
```

Bring that value into range. Theme sound needs Claude Code v2.1.329 or later.